**Worked example: what a team gets from a Rubrik Code Guardian review**

Consider an engineering team that runs a review with Rubrik Code Guardian, the Claude-powered code security service listed on the Claude Marketplace. Four of the features that the listing describes shape what happens to the team's code and what the team receives.

*Where the review runs.* Under the secure scanning feature, the review works from an air-gapped copy of the code, meaning a copy kept cut off from other systems. That copy is examined in an isolated environment, and the environment is removed when the run ends. The team's live repositories stay untouched.

*How weaknesses are shown.* Suppose the code contains several weaknesses that look unrelated when read one by one. Attack path discovery is meant to show where such separate weaknesses link into a real route to the team's systems. The team sees that route instead of a long list of isolated flaws.

*How the team picks a starting point.* The ranked findings feature gives confirmed issues a score under CVSS, the Common Vulnerability Scoring System, which rates how severe a vulnerability is. The listing says the scores are there so the team knows what to fix first.

*How fixes enter the team's work.* If some confirmed issues are critical, the remediation tickets feature can turn them into tracked tickets. Remediation here means fixing the issue, and the listing's point is that fixes move forward without anyone copying details over by hand.